A platform engineer at a logistics company keeps her infrastructure in Terraform. Her deployment pipeline needs an identity of its own inside the company's Anthropic organization, and she does not want it tied to any one employee.

The Anthropic Terraform provider has a resource for this, `anthropic_service_account`. It manages a service account, which is a named non-human identity within the caller's organization. The provider manages an Anthropic organization and Claude Managed Agents resources as code. `terraform init` installs it from the Terraform Registry for any configuration that uses `source = "anthropics/anthropic"`, the only official source address. The provider is in public beta, so breaking changes may require updates to her configuration. She declares the identity like this:

```terraform
resource "anthropic_service_account" "example_service_account" {
  name = "ci-deploy-bot"
}
```